**Runbook: readying a workstation for a .NET tool that lists and calls Claude models on Bedrock**

Follow these steps in order for a C# tool that uses Amazon Bedrock's `bedrock-runtime` endpoint. An AWS account with programmatic access must already exist.

**Step 1: AWS CLI.** Install it at version `2.13.23` or any newer version.

**Step 2: Credentials.** Either run the AWS configure command, or open **Command line or programmatic access** in the AWS dashboard and follow the directions in the window that appears.

**Step 3: Verification.** Finish the CLI setup by confirming that the credentials work:

```bash
aws sts get-caller-identity
```

**Step 4: Anthropic package.** Add the Bedrock package at a fixed version:

```bash
dotnet add package Anthropic.Bedrock --version 0.14.1
```

This release predates API version `2026-10-21`, which the latest SDK sends by default. Claude models numbered 4.6 or lower don't support that API version on Bedrock and can answer it with a 400 error. Check the project's other references as well: where the `Anthropic` package is one of them, its version has to stay under 13.

**Step 5: Region.** Define the `AWS_REGION` environment variable. A region written in the AWS configuration file is of no use to `Anthropic.Bedrock` 0.14.1, so this step is required even when step 3 succeeded.

**Step 6: AWS's Bedrock client.** Anthropic's example for listing the models available on Bedrock also depends on AWS's own client, which is a separate install:

```bash
dotnet add package AWSSDK.Bedrock
```

At the end, the machine has working credentials and `AWS_REGION` set, and the project references both `Anthropic.Bedrock` 0.14.1 and `AWSSDK.Bedrock`.